**How do I turn on the advisor tool? My normal messages call doesn't mention it anywhere.**

The advisor tool in the Claude API is a beta server-side tool that lets the model handling your request (the executor) consult a second model (the advisor). Because it is in beta, you opt in on the request. In the Python SDK, use the beta namespace and pass the beta name:

```python
response = client.beta.messages.create(
    ...,  # model, messages, and tools including the advisor tool
    betas=["advisor-tool-2026-03-01"],
)
```

If you build HTTP requests yourself, send the equivalent header instead:

```
anthropic-beta: advisor-tool-2026-03-01
```

Either route works: the `betas` argument on `client.beta.messages.create(...)` and the `anthropic-beta` header carry the same value, `advisor-tool-2026-03-01`.